An e-learning company produces lengthy forklift training modules. A manager objects to involving two models, reasoning that a second and pricier model can only raise the bill.

The proposal is the advisor tool on the Claude Messages API (beta, header `advisor-tool-2026-03-01`): a lower-cost executor such as Claude Haiku 5.5 consults an advisor such as Claude Opus 5.6 mid-generation for a plan or course correction. What the advisor writes is short. Its output is typically 400 to 700 text tokens, or 1,400 to 1,800 tokens in total when thinking is included, billed at the advisor model's rates.

The saving, compared with having the advisor model write everything, comes from who generates the final output. The executor writes the full module at its lower rate. Actual advisor token counts appear in the `advisor_message` entries of `usage.iterations`, since top-level `usage` covers the executor only.